**We use Claude Code through Amazon Bedrock. I figured session-to-session messaging needs an Anthropic login, so we're out of luck, right?**

For sessions on the same computer, you're covered. Same-machine cross-session messaging works on every provider, including Amazon Bedrock, Claude Platform on AWS, Google Cloud's Agent Platform and Microsoft Foundry. It also works in sessions that have feature-flag fetching turned off. The condition is the version: on those providers, and whenever flag fetching is off, you need Claude Code v2.1.248 or later. Your assumption does hold for sessions beyond your machine. Claude can't find cloud sessions or sessions on your other computers from Bedrock or those other providers, since that needs Remote Control and a claude.ai sign-in.